Roughly 1.6K pull requests created and 1.3K merged each week by May, up from around 700 created and 600 merged per week in early November, amounts to about a doubling. Clara Park, a software engineer on Sendbird's AI/ML team, gave those numbers for Delight.ai in an interview with Anthropic. She dated the rise from November, when the company adopted Claude Code, and said it tracks the growth in its token usage of that tool.